**Anthropic asked us something in a Safety Notice. I was going to upload a reply JSON to the bucket. Is that how it works?**

That depends on the notice's `kind.type`. In Enterprise Frontier Safeguards (beta), a Safety Notice is a message from Anthropic about your Safety Cases or your organization.

If the kind is `question`, contact your Anthropic account team to answer it. If the kind is `response_requested`, answer by writing the response file for the Safety Case named in `case_ids`. That file reports what your investigation found and goes to `review-responses/<case_id>.json` in your Case bucket on Amazon S3, or `<organization ID>/review-responses/<case_id>.json` in Google Cloud Storage.